`/api/v1/tags/hosts` is the Datadog REST API path for host tags. A `GET` on it returns all tags by host. Appending a host, as in `/api/v1/tags/hosts/{host}`, narrows the path to the tags for that one host, and this form accepts four methods: `GET`, `POST`, `PUT` and `DELETE`. The `datadog-api` skill in Anthropic's claude-tag-plugins repository lists both forms in its endpoint reference.

```
GET /api/v1/tags/hosts
GET/POST/PUT/DELETE /api/v1/tags/hosts/{host}
```